Archived personal keys on Claude Platform stay archived. A personal key is an API key that belongs to an individual user, and it is archived when that user is removed from the organization. A later invitation back to the same organization does not restore it. The returning user needs to create new keys, and any code that held an old key has to be given a new one.